**Claude is off for our whole Slack workspace, but we want a pilot in one channel. Must I copy the workspace's model onto it too?**

No copying is needed. In the Claude Tag API (beta, Claude Enterprise only), each setting is inherited on its own. Send Update Slack Channel just the switch:

```json
{"settings": {"enabled": true}}
```

The channel's `true` beats the workspace's `false` because the channel is the nearer level. As long as the channel stores no `model`, it still inherits the workspace's model. Setting one value doesn't detach the channel from its workspace for the others. The exception to keep in mind is `reply_mode`, where only the channel's own value ever applies.